**Verify** is the button that runs Anthropic's check on a customer-managed encryption key (CMEK); on Claude Enterprise, the check happens on **Add**. A key fails at this point if it does not carry your Anthropic organization ID, which goes in a key policy condition, a label, or a tag depending on the key management service. On Claude Platform on AWS, the key policy names your AWS account instead of that ID.